**Q: I thought the `DirectoryAdded` hook only covered `/add-dir`. Why does my TypeScript Agent SDK handler see `source: "register_repo_root"`? And is the path relative?**

The slash command is one of two routes. `DirectoryAddedHookInput` sets `source` to `"slash_command"` when `/add-dir` added the directory, and to `"register_repo_root"` when the SDK control request added it. Your handler saw a directory that came in through the control request. As for the path, `directory` holds the absolute path of the added directory, so you don't need to resolve it against a working directory.

```typescript
type DirectoryAddedHookInput = BaseHookInput & {
  hook_event_name: "DirectoryAdded";
  directory: string;
  source: "slash_command" | "register_repo_root";
};
```